**Q: I thought `/create-viz` in the Data Analyst plugin was the command for interactive dashboards. Is that right?**

No, dashboards have their own command. In Anthropic's Data Analyst plugin (anthropics/knowledge-work-plugins), `/create-viz` creates publication-quality visualizations with Python. Interactive HTML dashboards with filters and charts are built by `/build-dashboard`.

A third command is relevant once the work is done: `/validate` QAs an analysis before you share it, with methodology, accuracy and bias checks. So for a polished chart made in Python, choose `/create-viz`. For an HTML dashboard that people can filter, choose `/build-dashboard`. For a quality review ahead of sharing, choose `/validate`.